**Q: I'm new to this. My overnight scheduled agent on self-hosted Claude Managed Agents seems to sit there waiting for someone to approve something. How do I make it run unattended?**

A scheduled run can stop to wait for a person, even though nobody started it and nobody may be watching. This has a cost beyond the stalled task, because a wait for approval can hold a worker for an hour.

Two changes address it. First, give the agent tools that need no approval, so that using them doesn't trigger a wait. Second, say in the run's first message that nobody is there to answer questions. A sentence such as "This run is unattended, and nobody is there to answer questions" does that job.